**Sizing the `description` of a Claude API tool**

A tool's `description` carries more weight than anything else in how well Claude uses that tool, by a wide margin. The field belongs to a user-defined tool definition sent in the `tools` parameter of the Claude API, for supported models such as claude-opus-5-6. Each added piece of context improves Claude's judgment about the right moment to call the tool and the right way to call it. The recommended floor is 3–4 sentences per tool, and a complex tool deserves a longer text.